**I'm in sales and live in Salesforce all day. A colleague mentioned Claude can work with it now. What can it actually do for someone like me?**

Your colleague is probably thinking of the Salesforce in Claude plugin, which Anthropic announced in "Bringing Salesforce into Claude." According to that announcement, sellers can use the plugin for four kinds of work: researching companies, preparing for calls, reviewing pipeline, and drafting CRM updates. For that last task, the stated capability is drafting the updates to the CRM, the customer relationship management system. The announcement is listed with the enterprise announcements on the Claude Resources page at claude.com/resources.